Five months ago, a startup founder named Olumide submitted a proposal to the Model Context Protocol (MCP) and then got busy with a launch. No maintainer has taken it on. He assumes the pull request can sit open indefinitely until he has time again.

SEP-1850, accepted on 2025-11-28, includes a rule for this case. If a SEP (an MCP proposal) does not find a sponsor within six months, Core Maintainers may close its pull request and mark the SEP as `dormant`. A sponsor is a Core Maintainer or Maintainer who champions the SEP through review. The wording is "may", so closure is something Core Maintainers can choose to do, and `Dormant` is listed among the terminal states. With about a month left, Olumide's practical move is to tag potential sponsors from the Maintainers list in his pull request.